Kenji sells swimwear through an online store on Shopify, and his sales rise and fall with the seasons. He wants to know how much history a restocking plan will draw on. Shopify is the preferred data source for the inventory-planner skill in Anthropic's Small Business plugin, which pulls three things from it. The first is orders with line items over a lookback window of at least 90 days, or 400 days if seasonality is in scope. The second is inventory levels per variant per location. The third is product and variant records, which supply cost, price and vendor. If Kenji wants seasonality in scope for his plan, the 400-day window is the one that applies.